**Self-hosted environment ARN**

The self-hosted environment ARN is an Amazon Resource Name that belongs to your Amazon Bedrock project. In Claude Managed Agents on Amazon Bedrock (beta), it directs a session's tools to run on your own machine. Set it as the environment ID when you create the session. The field name depends on the SDK language:

| Language | Field |
| --- | --- |
| Java | `environmentId` |
| PHP | `environmentID` |
| C#, Go | `EnvironmentID` |
| Other SDK languages | `environment_id` |